**True or false: what a self-hosted sandbox keeps local in Claude Managed Agents**

In the Claude Managed Agents beta, a self-hosted sandbox moves tool execution onto your machines, where a program called a worker carries out the agent's bash and file tool calls. The alternative is a cloud environment, in which Anthropic runs the sandbox. Test each statement before reading its answer.

**1. "A file the agent creates in a self-hosted sandbox stays on my worker."**
True. The sandbox's files and processes remain on the worker, which is the reason this option fits work on data that can't leave your network.

**2. "So the contents of a file the agent reads never leave my network."**
False. Anything that a tool returns to the model reaches the Managed Agents service. If a bash command prints twenty lines of a log, those lines are the tool result, and they travel to Anthropic even though the log file doesn't move.

**3. "Sending tool results to Anthropic happens only with cloud environments."**
False. Under both options, the conversation history and the tool results go to the Managed Agents service, which Anthropic operates. That path is how the model learns the outcome of each tool call.

**4. "Web search and web fetch requests originate from my worker."**
False. Both tools run on Anthropic's side rather than in the sandbox, and choosing a self-hosted sandbox doesn't relocate them.

**5. "Self-hosting the sandbox changes how long conversation history is kept."**
False. The retention of conversation history is the same with either option, and so is the compliance coverage of Managed Agents.